The Promptfoo evaluation suite in the Text-to-SQL with Claude cookbook, found in Anthropic's claude-cookbooks repository, is not expected to pass completely on a first run. Its README states that "Not every test will pass out of the box" and explains why: the authors designed the evaluation to be moderately challenging.